`traces.content_mode` and `traces.enabled` are two trace settings on a Claude API telemetry destination, the beta resource for OpenTelemetry export. `content_mode` decides what the exported spans contain. It defaults to `metadata_only` on create, and passing `null` in an update also sets `metadata_only`. `enabled` decides whether the destination receives traces. Its default on create is true, and `null` is not a permitted value for it.